A developer's bug-triage agent handles calls to her own ticket functions correctly. Yet the session sometimes sits waiting when the agent reaches for a tool she didn't write, and her code shows no prompt.

Her Claude Managed Agents (beta) loop handles only `agent.custom_tool_use`, the event for tools the client executes. Built-in tools emit `agent.tool_use`, and tools from MCP servers emit `agent.mcp_tool_use`. Such a call pauses for a decision when `evaluated_permission` is `"ask"`, which happens under `always_ask`, or under `auto` with no determination. The loop needs a branch that answers with `user.tool_confirmation`. In TypeScript, inside the `switch (event.type)`:

```typescript
case "agent.tool_use":
case "agent.mcp_tool_use":
  if (event.evaluated_permission === "ask") {
    await client.beta.sessions.events.send(session.id, {
      events: [
        {
          type: "user.tool_confirmation",
          tool_use_id: event.id,
          result: (await approve(event)) ? "allow" : "deny",
        },
      ],
    });
  }
  break;
```

She writes `approve()` to ask a person or apply a rule. When nobody is watching the run, the answer should be `deny`.